"We're OK with burning token spend in exchange for intelligence. Whatever is the smartest, all the time. We'll figure out optimization later." That was the model selection policy stated by Zain Lakhani in a Q&A with Anthropic, and at that time it meant that every agent task ran on the most capable model. Lakhani was describing Pendo, the product analytics company where he is Chief AI Officer and which built Novus on Claude Managed Agents.